**Q: Our Claude app still fails 18% of eval cases after `/claude-api hillclimb`. Does that mean the model can't handle 18% of the work?**

It might not mean that. A single failure rate hides why each case scored zero. Some zeros can be refusals, some can be harness or serving errors, and some can be timeouts. Only the remainder are genuine capability misses, where the attempt ran and fell short.

When the causes are mixed, the hill-climb's final report should carry a failure taxonomy, which is a count of failures in each of those classes. Go through the cases behind your 18% and report how many were refusals, how many were harness or serving errors, how many timed out, and how many were real misses. The last count is the one that speaks to capability.